Keeping bad input out of a user-management API involves rejecting malformed email addresses with a regex, checking required fields on all inputs, and applying data type and length constraints. It also means stopping the same email from being used twice and confirming that the password and its confirmation match at registration. Anthropic's guide "Scaling agentic coding across your organization" lists these five items as the validation requirements in its sample Claude Code prompt for building a REST API.